**Code review: disabling Claude Code dynamic workflows in managed settings**

*Proposed change to managed-settings.json for an Enterprise plan organization, described as "limit long autonomous runs for the support group":*

```json
{
  "disableWorkflows": true
}
```

**Comment 1, scope.** The key and value are correct, but this disables Claude Code dynamic workflows for the entire organization, engineers included. An owner can also turn them off organization-wide by toggling Workflows off in Organization settings > Claude Code. Neither method targets one group.

**Comment 2, suggested alternative.** The concern is fair, since workflows are on organization-wide by default and a single run can go for hours and consume more tokens than a typical session. Use custom roles instead. For members on custom roles, the capability follows the additive model, so a role has to grant it before they can use it. Leave Claude Code dynamic workflows off in the support group's role, and check that none of their other roles grants it.

**Comment 3, a separate switch.** Routines that run Claude Code autonomously in the cloud, on a schedule or from a webhook, fall under the Scheduled tasks capability (formerly Routines). Turning that off also disables scheduled tasks for Cowork in the cloud and scheduled routines in the new unified Claude experience.

**Comment 4, where to edit.** Both capabilities are on the role's Capabilities tab. The editor's Permissions, Connectors, and Models tabs handle admin permissions, connectors, and model access respectively.